When an existing Lovable app needs a modification, for example "add dark mode to my project", the request can be sent from Claude Code and the resulting edits reviewed as unified diffs, which display the lines added and removed. After reviewing them, the user has two paths: keep refining with further requests, or publish. The Lovable plugin provides this workflow through its `/lovable:iterate` command.